For licensing visual content from a Claude conversation, images and videos have separately named tools, `license_image` and `license_video`. Three more tools relate to licensing as well: `get_available_download_sizes`, `get_rights_faq_answer`, and `list_my_products`. All five belong to the Getty Images MCP server, and its Claude marketplace listing on claude.com names each of them among the server's tools.